In its trade secret mode, the ip-legal plugin's infringement-triage skill (from Anthropic's claude-for-legal repository) describes misappropriation as either of two things: acquisition by improper means, or disclosure or use in breach of duty. Citing 18 U.S.C. § 1839(6), the skill says that improper means include theft, bribery, misrepresentation, breach or inducement of breach of a duty to maintain secrecy, and espionage, whether electronic or otherwise.